One endpoint of a crossword-hint app should have its answers computed in US data centers, while the other endpoints stay as they are. The developer considered creating a second workspace just for that route.

A single parameter does it. On Claude Platform on AWS, `inference_geo` sets the inference geography, meaning where the model runs, for each request. With the Python SDK:

```python
from anthropic import AnthropicAWS

client = AnthropicAWS()
message = client.messages.create(
    model="claude-opus-5-6",
    max_tokens=1024,
    inference_geo="us",
    messages=[{"role": "user", "content": "Hello!"}],
)
print(message)
```

The client reads `AWS_REGION` and `ANTHROPIC_AWS_WORKSPACE_ID` from the environment. US inference carries a 1.1x pricing multiplier.

The parameter is supported on Claude 4.6 and later models, which includes Claude Opus 5.6. Requests with `inference_geo` on earlier models return a 400 error, so the line must be removed if this route ever switches to Claude Haiku 4.5.